**Did ChatAndBuild compare other AI models before going with Claude, or just pick it?**

It compared them. Anthropic's case study says ChatAndBuild tested every major AI model before choosing Claude for its no-code app development platform. CEO Christel Buchanan explained the outcome this way: "While other models struggled with multilingual consistency or generated brittle code, Claude delivered production-quality applications from natural language across 40+ languages." She also called the choice more than a technical decision, describing it as "a strategic bet on the future of human-AI collaboration." The comparison is ChatAndBuild's own evaluation.